A branch that needs rebasing should be handled on your own machine or with the Claude Code CLI run outside GitHub's action, with the result pushed afterward. Allowing the git command through `--allowedTools "Bash(git rebase:*)"` is not a way around this, because the rule sits in Claude's system prompt and holds even when the tool is granted. The FAQ for the Claude Code GitHub Action (anthropics/claude-code-action) states that Claude will explain the limitation and decline instead of running the rebase.